Your own sandbox image, when you run self-hosted Claude Managed Agents on Kubernetes, has to be refreshed with each release you upgrade to. First compare your Dockerfile with `kubernetes/sandbox/Dockerfile` in the new archive. Then rebuild the image and push it. Skipping this leaves sessions on an outdated image, and such sessions can lack features or fail to start altogether.